**Same prompt, different credential, different sender type**

On Claude Platform, the sender that the Safety Cases API (beta) reports for a Safety Case's flagged message depends on what sent it. A service account yields a `service_account_id` in a `service_account_actor`. A workspace key yields an `api_key_id` in an `api_actor`. A personal key or a user's sign-in yields the account's `user_id` and `email_address`, which identify the account and not the person who wrote the prompt. The email can be `null`, and it always is in an organization without a parent organization. That last type is `user_actor`.